**Is there any type of data that disqualifies an organization from Enterprise Frontier Safeguards on Claude Platform?**

Yes, protected health information (PHI). On Claude Platform, accepting the terms opens access to Enterprise Frontier Safeguards (EFS) only for organizations that don't process PHI. Holding a Business Associate Agreement (BAA) with Anthropic does not lift this restriction, so an organization that processes PHI stays outside EFS with or without a BAA.

EFS is the feature, in beta when offered to your customers, that sends their safety data to a bucket you or they hold. A BAA also narrows platform choice: with one, EFS is not currently available on Amazon Bedrock or on Claude Models on Google Cloud (Google managed).